Monitoring for a weather-report generator shows zero failed script runs, yet some reports arrive with no temperature chart. The monitor only looks for a non-zero `return_code` in each Bash result from the Claude API's code execution tool, the sandbox in which Claude runs commands.

It misses a second kind of failure. When the tool itself returns an error, the error appears inside the tool result block, as content with an error type and an `error_code`:

```json
{
  "type": "bash_code_execution_tool_result",
  "tool_use_id": "srvtoolu_01VfmxgZ46TiHbmXgy928hQR",
  "content": {
    "type": "bash_code_execution_tool_result_error",
    "error_code": "unavailable"
  }
}
```

The outer `type` is the same one a successful Bash call uses, so the monitor has to read the inner `content.type`. A value of `bash_code_execution_result` means there are fields such as `return_code` to inspect. A value of `bash_code_execution_tool_result_error` means the monitor should record `error_code`; here `unavailable` says that the tool is temporarily unavailable.